Generating a large export might keep a user-defined tool busy for a long time after Claude calls it. The Claude API offers an optional alternative to waiting: respond to the call right away with a `tool_result` block, let the export keep running, and deliver its output afterward. An application that takes this route has to modify its standard loop keyed on `stop_reason`. The feature is called async tools.